A furniture-assembly help app should be able to send prompts to Claude and count tokens, and do nothing else. Its developer wonders whether a prebuilt permission set is the only option.

On Claude Platform on AWS (Anthropic-operated Claude with AWS IAM access control), AWS provides managed policies for common access patterns. When none fits, a custom policy in standard IAM syntax can grant or deny specific `aws-external-anthropic` actions on specific workspaces. This statement allows two actions on any workspace:

```json
{
  "Effect": "Allow",
  "Action": [
    "aws-external-anthropic:CreateInference",
    "aws-external-anthropic:CountTokens"
  ],
  "Resource": "arn:aws:aws-external-anthropic:*:*:workspace/*"
}
```

It isn't enough alone. The custom policy must also grant `sts:GetWebIdentityToken` and `sts:TagGetWebIdentityToken`, which the gateway uses to obtain a JWT for Anthropic. Without either one, requests fail with a 403 `permission_error` that names the denied action. A principal using an API key instead of SigV4 also needs `aws-external-anthropic:CallWithBearerToken` on `"Resource": "*"`.